On launch day for a nonprofit's donor-outreach agent, its lone developer wants to relabel a stored login and mark it as production. She prefers a single terminal command to writing a program.

A curl request to the Claude API's beta Update a Credential endpoint does it. The endpoint edits a credential stored in a vault, so she sets `VAULT_ID`, `CREDENTIAL_ID` and `ANTHROPIC_API_KEY` in her shell first:

```bash
curl https://api.anthropic.com/v1/vaults/$VAULT_ID/credentials/$CREDENTIAL_ID \
    -H 'Content-Type: application/json' \
    -H 'anthropic-version: 2026-10-21' \
    -H 'anthropic-beta: managed-agents-2026-04-01' \
    -H "Authorization: Bearer $ANTHROPIC_API_KEY" \
    -d '{
          "display_name": "Example credential",
          "metadata": {
            "environment": "production"
          }
        }'
```

The call is a POST. `display_name` sets the readable name, and `metadata` is a patch that upserts the `environment` key while preserving other keys. The endpoint also accepts an optional `anthropic-workspace-id` header, which this request leaves out.